**Q: What company background does the litigation-legal in-house setup collect? I filled in something similar for another legal plugin and would rather not retype it.**

You may not have to. If another `-legal` plugin already has a populated `## Company profile` block, the `/cold-start-interview` skill in the litigation-legal plugin (anthropics/claude-for-legal) tells Claude to copy it rather than re-enter it.

Pillar 0 (Company profile) of the in-house path records team-level context:

- Org or legal entity
- Industry
- Public, private or subsidiary status
- Regulated status
- Core jurisdictions, both operational and frequent fora
- Headcount and legal team size
- Key internal contacts (GC, CFO, HR lead, Comms, CISO, Board lit/audit chair), with names and when to loop them in
- The counsel's own name and reporting line